At four in the morning a shift supervisor learns that the per-part numbers didn't add up to the total. She still has to know which machines her crew must stay away from.

In Anthropic's Claude for Manufacturing plugin, the morning-plant-pulse engine `pulse_compute.py` prints a short summary of each run. When a subtotal does not reconcile, it exits 2 and lists the failed checks. On exit 2 nothing the engine wrote is used, with one exception: the `safety:` lines it printed. Those lines carry the wording about machines to lock out, so she still gets them.

The lines can also be produced alone, with `--safety-only` in place of `--out`:

```
python3 -I ../scripts/pulse_compute.py --exports exports --safety-only
```

This prints the `safety:` lines and writes nothing. The plugin's `daily-production-report` skill runs the engine this way.